**Our customers never touch the Claude API directly, so why would their EFS eligibility matter?**

*They only use our open chat UI.*

An open chat where people ask in their own words and get whatever Claude writes is a promptable offering. It gives your end customers something close to general API access to Claude, and they decide what it's used for, even though they reach it through your interface. For that reason each one has to be eligible for Enterprise Frontier Safeguards (EFS) when you first serve them with EFS. Eligibility for zero data retention (ZDR), on the certain models where this applies, follows the same rule.

Ineligible customers aren't shut out of your product. You can serve them with standard data retention and human review, as Anthropic's Covered models article describes.